**`"drop_block"` as recovery**

`"drop_block"` is the `prefix_mismatch_behavior` value for recovering after a prefix check 400 error on the Claude API, which signals that content before a resent thinking block changed. Send it on the later requests of the conversation that failed; the API drops the invalid blocks and the request succeeds. Dropping thinking has a cost, so don't send it on all conversations to hide errors. It requires the beta header `thinking-binding-controls-2026-08-01`. The Python `thinking` argument, for a model such as Claude Opus 5.6:

```python
thinking={
    "type": "adaptive",
    "block_binding": {"prefix_mismatch_behavior": "drop_block"},
}
```